**Decision guide: the Claude eval costs more than the budget allows**

You have priced a full eval run of a Claude app as N cases × R reps (repetitions of each case) × the per-case cost from a small pilot run, and the total is too high. Three levers can bring it down.

| Lever | What changes |
|---|---|
| Cheaper judge | The model that grades outputs is swapped for a less expensive one |
| More aggressive caching | The run makes heavier use of the cache |
| Trimming | Only the discriminating cases are kept for each round |

**Considering the judge?** This lever exists only for model-graded evals, where judge input and output tokens count toward each case's total.

**Considering caching?** Reprice all the `usage` fields. Cache writes are charged at 1.25× the input price, and cache reads at a model-specific rate, alongside base input and output at the normal rates.

**Considering trimming?** Use the pilot results to rank cases by how much signal they carry. The measures are score variance across reps, distance from the median and judge disagreement. Keep the top K. A case that passes every time, or fails every time, says nothing about whether one round improved on the last.

Trimming brings a rule about comparisons. The K cases run in every round of iteration. The complete set runs twice: once on the baseline, and once at the end on the winning variant as confirmation. Scores on K cases and scores on all N describe different populations, so they never belong in the same comparison.

Trimming also changes the case count in the formula, which means the revised math, with its low-high range, goes back to whoever approves the spend.